A math question stem usually has the property its author picked it for plus another the author wasn't looking for. To expose the unintended one, Claude is told to calculate the numbers exactly as written, including totals, plotted coordinates, first differences and column-by-column ratios, for instance in a few lines passed to:

```
python3 -c
```

This computation is the first step of Gate B, the distractor check in k12-check-for-understanding, a skill in Anthropic's GitHub repository anthropics/k12-teacher-skills.